**No reply yet on my Claude support ticket. I usually file a fresh one to bump it. Good idea?**

With Anthropic support that tends to backfire. A second request about the same problem becomes a duplicate, someone has to re-triage it, and the answer usually arrives later as a result. The guidance is one conversation per issue.

To follow up, write another message in the conversation you already have. You can do that in the support messenger or by replying to the email thread. Doing so puts the conversation back into the queue, and its full history stays attached. Response times differ by plan and by the severity of the issue.